**Dev server prompt in Auto and Bypass modes on Windows**

The Auto and Bypass permission modes of Code sessions on Windows gained a prompt in Claude Desktop v5.1231.0 (2026-11-10). Under an organization's configuration, on third-party (3P) deployments, those sessions were changed to ask before starting a project's dev server. The change made Windows behave as macOS and Linux do.